An SEC filing cited in an earnings update should open in the EDGAR viewer, and a reference to earlier guidance should lead to the prior quarter's materials. The release, call transcript and presentation all need links as well. None of these addresses may appear as bare text; each is formatted as a clickable link and tested to confirm that Ctrl+Click reaches the right page. Anthropic's earnings-analysis skill, in anthropics/financial-services, sets these hyperlink requirements in its Step 15 checklist.